Who the user is, which role they play, which app the token belongs to and when it is valid are all stated in required claims. Identity goes in `user_id`, which must uniquely identify the user, and `user_name`, capped at 80 characters. The role goes in `role_type` (1 = customer, 2 = agent). The app goes in `app_key`, which takes the SDK Key and not the API Key. Issue and expiration times go in `iat` and `exp` as epoch timestamps. These six fields form the mandatory JSON Web Token payload for the Zoom Cobrowse SDK, according to the Zoom plugin's cobrowse guide.